During code review at a company that makes an event-ticketing agent, a pull request proposes polishing the wording of the "say what you're doing" nudge and applying it to every stored conversation. A second commit deletes nudges that have already done their job.

Both changes should be rejected for Claude Fable 5.2. These nudges are turn-scoped system messages, appended after tool results with `clear_at: "next_user_message"` (beta, header `mid-conversation-system-clear-at-2026-08-21`) on platforms that support mid-conversation system messages. Once sent, a reminder is part of the history. Rewording or removing it counts as editing an earlier turn, and that invalidates the thinking blocks after it. By default the Messages API then rejects the request, and the Message Batches API drops those blocks.

The agent loop should resend each past reminder in `messages` exactly as it was on all later requests.